A junior privacy lawyer runs a proposed activity through triage and gets back a label that sounds more serious than the usual call for an assessment. She asks herself who else must be involved. In the use-case-triage skill of Anthropic's privacy-legal plugin (repository anthropics/claude-for-legal), DPIA MANDATORY means that a regime-mandated data protection impact assessment is required. The skill describes this as a harder bar, where involvement of the DPO (data protection officer) or GC (general counsel) is likely. For this classification, the skill tells Claude to research the applicable regime's trigger and to cite primary sources. That gives her citations to verify, since the plugin's outputs are drafts for attorney review, and a signal that she will probably need to bring in the DPO or GC.